**I'd like to label our managed MCP entry "Acme CRM" so it looks friendlier in Claude Desktop. The name's cosmetic, right? And is the entry even needed if people have the Salesforce plugin?**

The name does real work, so keep it exactly `salesforce`. The Salesforce plugin defines an MCP server under that name. Claude Desktop pairs your managed entry with the plugin's server by comparing names, and then connects the server using the client ID you supplied, which is the Consumer Key from your Salesforce org.

You do need the entry. If it's missing, users who install the plugin receive its skills but none of its Salesforce tools. The rule applies both in the Enterprise Admin Console and in the `managedMcpServers` key of managed configuration.